A network administrator is configuring the path rules on a reverse proxy in front of the company's trace collector. He needs the exact address where incoming trace posts will land.

The Anthropic Terraform provider's `anthropic_telemetry_destinations` data source gives it through two attributes. The first to read is `items.traces.endpoint_url`, the full URL that the API posts traces to, exactly as registered. If the destination doesn't have one, the value is `null`.

In the `null` case the API falls back to the destination's top-level `endpoint_url`, the base URL of its OTLP/HTTP endpoint, and appends `/v1/traces`. So the administrator uses `traces.endpoint_url` unchanged when it is set. Otherwise he takes the item's `endpoint_url`, adds `/v1/traces` to the end, and allows that path.